**Language support in Claude voice mode**

Claude voice mode, the feature for spoken conversations with Claude, is not limited to English. It supports many more languages, and that support covers all plans (Free, Pro, Max, Team, and Enterprise) and all three surfaces: Claude Mobile, Claude Desktop, and web. Support for languages other than English is in beta, and voice mode as a whole is also a beta feature.